**Empty defaults for clean messages in Claude API moderation code**

A comment that breaks no rule should produce an empty category list and no explanation, while a violating one should produce both details. Anthropic's Python moderation examples get there by gating two `.get` lookups on the Boolean `violation` key. Before that, they pick the first text content block out of the Claude API response with `next(...)` and decode it with `json.loads`.

```python
import json

def parse_assessment(response):
    text_block = next(block for block in response.content if block.type == "text")
    assessment = json.loads(text_block.text)
    contains_violation = assessment["violation"]
    violated_categories = assessment.get("categories", []) if contains_violation else []
    explanation = assessment.get("explanation") if contains_violation else None
    return contains_violation, violated_categories, explanation
```

The helper name `parse_assessment` is illustrative.